`last_written_by` and `last_written_at` are required provenance fields in the quality register record of the claude-for-manufacturing plugin (GitHub repository anthropics/claude-plugins-official). Both of the skills that produce the record write them. `last_written_by` is a string holding one of two skill names, `ncr-writeup` or `root-cause-capa`. `last_written_at` is a timestamp with zone. In the contract's sample row, which shows an NCR (nonconformance report) after both skills have run, they read:

```yaml
last_written_by: root-cause-capa
last_written_at: 2026-08-13T15:02:00-04:00
```